**Worked example: a newcomer plans emails and automations with the Customer.io plugin**

Consider a marketer who uses Claude, has never had a Customer.io account, and wants to try building an automation and writing an email there. This example matches each of her needs to a statement in the Claude marketplace listing for the Customer.io plugin.

Her first need is a link between Claude and Customer.io. She opens the plugin's page at claude.com/marketplace/plugins/customer-io. The plugin makes that link with the official Customer.io MCP connector, where MCP is short for Model Context Protocol.

Her second need is an account. Because the listing says that people new to Customer.io can create one while they connect, she can sign up in the course of connecting Claude rather than beforehand.

Once connected, she turns to Journeys, the Customer.io area where the listing places automations, segments and profiles. It says the plugin lets users build these three things and also analyze them. She might ask Claude to build a segment and an automation, then later ask for an analysis of each.

Last comes the message itself. Emails belong to Design Studio, a second Customer.io area named in the listing, and the capability stated for it is drafting. She asks Claude for a draft of a Design Studio email to go with her automation.